Better security and observability are what a Claude API integration gains by giving up a key that no identity owns. Consider a reporting job configured by two colleagues who have both since moved to other companies: if its key acts as no one, the job's credential is still valid today. On Claude Platform that key type is the workspace key, now legacy, and its survival past the departure of whoever set it up is why it should be replaced.